**Keeping a role limit on SSH working behind a proxy**

Farida administers an Enterprise organization whose network proxy strips standard browser headers. She had allowed only certain roles to reach servers over SSH, and she wants to know whether that limit still holds now that the standalone Claude Science app has closed.

It depends on the Claude desktop app version. For members who connect through a proxy that changes or removes standard browser headers, and for members of HIPAA organizations, versions earlier than 20.35637.0 stopped applying the role-based SSH limit when the standalone app closed.

Farida should have these members update to 20.35637.0 or later once it's available. Until they do, an Owner can turn off **SSH** for the whole organization in **Organization settings > Claude Science**. That switch itself takes effect only in desktop app version 18.57950.2 or later.